Removing thinking blocks before handing a Claude API conversation to a different model may look like tidy routing code, but it should never be done under preserved thinking. A filter that fires on the switch alters the replayed history, which makes it an edit by the harness. Thinking blocks are chained, since a signature records the block before it, and the removal can leave a later block without its predecessor. The name for that break is `predecessor_missing`.